Priya runs a small bakery and uses Claude to draft her weekly customer emails. One morning she watched a reply appear piece by piece on her screen and asked her nephew whether the AI was fetching a finished answer from a file somewhere. He sent her to Claude Academy's AI Capabilities and Limitations course, which names the mechanism at work: Next Token Prediction. The course treats it as the core mechanism of generative AI. A model working this way writes its answer word by word, choosing each word according to what tends to follow what came before. For Priya, that means her email is composed on the spot from patterns of language, one word after another. The lesson's video on the topic runs four minutes.